# Troubleshooting: a Get Cost By Dimension request fails

These checks apply to the Claude API's beta endpoint `GET /v1/organizations/analytics/cost`.

**Is the key the right kind?** The endpoint requires an Admin API key or an API key carrying the `read:analytics` scope.

**Is HIPAA readiness enabled?** Organizations with it enabled get a 400 error. A parent's cross-organization report omits such children and returns 400 if it has children and all of them have it enabled.

**Is `starting_at` valid?** This required, inclusive start must be timezone-aware RFC 3339, no earlier than 2026-01-01T00:00:00Z and, on the first page, on a UTC day at most 456 days before the current one.

**Is `ending_at` valid?** The exclusive end is required whenever `time_bucket_width` is set; otherwise it defaults to now or `starting_at` + 31 days, whichever is earlier. The span cannot exceed 31 days. Grouping by `claude_project_id` or a tag can lower that limit and can make `ending_at` required.

**Does `group_by[]` contain a tag?** Tags are written `tags.claude_project[<key>]` (a claude.ai Project tag) or `tags.claude_apps[<key>]`.

- Grouping by one returns 400 for a parent organization's API key, or where the organization can't use these tags.
- The two kinds share a limit of 5, separate from the 5 dimensions. With `time_bucket_width` "1h" or "1m", only 1 tag is allowed.
- Tags cannot accompany `group_by[]=rbac_group_id` or the `rbac_group_ids[]` filter.
- Tags carry the date-range limits of `claude_project_id` grouping, under which one `tags.claude_apps[<key>]` key counts as grouping by Project. Next to `claude_project_id` it needs daily buckets or none. Next to a Project tag or a second such key, it counts as another dimension for those limits, though not toward the 5 dimensions.